**Getting a very short, steered reply from Claude**

A developer who wants Claude to return an extremely brief answer, and to shape how that answer starts, has two levers according to a reference answer in Anthropic's Claude Cookbook RAG (retrieval augmented generation) guide of July 2, 2024. To steer the content, the developer supplies part of the response as the final entry in the messages list, a technique called pre-filling. To keep the output short, the developer sets a low value, for example 1, on the API parameter `max_tokens`, written as `max_tokens=1`.